To move Claude Desktop data to another computer in Claude for Government, you export it as a zip file, which requires the **Export…** button on the **Import & export** page. When the button or the whole page isn't there, two causes are likely: an outdated app, or an organization that hasn't turned on export and import. Install the latest Claude Desktop version and look again. If that changes nothing, your administrator needs to turn on **Export and import between computers**.